A hobbyist building a pub-quiz app in Ruby wants to send one trivia question to Claude and get an answer back. He has installed the `anthropic` gem and needs the smallest request that makes sense.

The Anthropic Ruby SDK sends a conversation to the Claude API with `client.messages.create`. This call asks Claude Opus 5.6 a geography question:

```ruby
require "anthropic"

client = Anthropic::Client.new

message = client.messages.create(
  model: :"claude-opus-5-6",
  max_tokens: 16000,
  messages: [
    { role: "user", content: "What is the capital of France?" }
  ]
)
```

The model is written as a Ruby Symbol, quoted as `:"claude-opus-5-6"` because the name contains hyphens. Each entry in `messages` is a plain hash with a `role` and a `content`, and `max_tokens` is set to 16000. The answer arrives in `message.content`, an array of blocks.